**Q: PR 1.1, PR 2.0 on a project-artifact status page. What do these numbers mean?**

They encode dependency order. The project-artifact skill from anthropics/claude-plugins-official numbers pull requests as X.Y. X is the stage, and it goes up when a PR is blocked on the previous stage. Y distinguishes PRs that can land in parallel inside one stage. So `1.1` and `1.2` can go alongside `1.0`, while `2.0` has to wait until all of stage 1 is merged. Because the numbering already shows what depends on what, the skill tells Claude not to draw a DAG (a dependency graph) for the PRs.